The person adding a connector for Claude is not always the person who runs the tool being connected. In that situation the Claude Tag admin can ask the service's administrator to create a service account for the agent, limited to read-only or to a specific project, and to return the credential over a secrets channel. As an alternative to that request, the admin can send the administrator a setup link.